# Deciding what to list in `--allowedTools` for Claude Code

In a non-interactive Claude Code run (`claude -p`), the `--allowedTools` flag names the tools Claude may use without a permission prompt. These questions help build the list.

**Does the task change or create files?** List `Read`, `Edit` and `Write`, which let Claude read, edit and create files without asking. The approval has exceptions, among them writes to protected paths and reads from network paths.

**Does the task run shell commands?** Add `Bash`. It covers most shell commands, not every one. In two permission modes, auto mode and plan mode, a classifier model can review the commands before they run.

**Does it need both?** A test-and-fix job does:

```bash
claude -p "Run the test suite and fix any failures" \
  --allowedTools "Bash,Read,Edit,Write"
```

**Will leaving a tool off the list block it?** Not necessarily. The flag pre-approves tools; it does not define the only tools available. A call to an unlisted tool goes ahead if that call needs no approval.

**What happens to an unlisted call that does need approval?** In Manual mode it is denied, unless something else approves it. A `PermissionRequest` hook can do that, and so can an MCP tool passed with `--permission-prompt-tool`. This matters for scripts that never choose a mode: on Claude Code v2.1.302 or later, a `claude -p` run starts in Manual mode when nothing sets a permission mode.

| Need | Choice |
| - | - |
| File work without prompts | list `Read`, `Edit`, `Write` |
| Shell commands without prompts | list `Bash` |
| Approval for unlisted calls in Manual mode | `PermissionRequest` hook or `--permission-prompt-tool` |